An infrastructure architect is preparing a lunchtime talk about new AI offerings. One slide claims that companies will be able to store Claude's safety records in their own cloud, and a colleague asks whether that means the safety checks go away.

The slide describes Enterprise Frontier Safeguards (EFS), and the checks remain. EFS combines two things: automated safety monitoring, and the option to keep the retained monitoring data in cloud infrastructure that the customer controls. The option concerns where that retained data is held.

Anthropic is introducing EFS for organizations whose privacy or regulatory obligations make Anthropic-held retention difficult. Claude Fable 5.2, Fable 5.1, and Fable 5 are Covered Models, meaning models designated for extra safeguards, with prompts and completions retained for at least 30 days by default. The architect should present EFS as a phased rollout that begins in Fall 2026.